# Code review: an overnight Managed Agents script

A developer submitted a cURL script for the Managed Agents beta (`managed-agents-2026-04-01`). It creates a general-purpose coding agent and runs it overnight with nobody watching. The submitted `tools` entry for `POST /v1/agents` was:

```json
{
  "type": "agent_toolset_20260401",
  "default_config": { "permission_policy": { "type": "auto" } },
  "configs": [
    { "name": "web_fetch", "enabled": true },
    { "name": "web_search", "enabled": true }
  ]
}
```

The script also replied `allow` to each tool call that paused.

**Comment 1: web tools.** In `agent_toolset_20260401`, the `configs` array turns single tools on or off by `name` and `enabled`. Nothing in this job's description needs the web, and a general-purpose or open-ended job should keep `web_fetch` and `web_search` off. Set both to `false`, and tell the people using the agent that changing `enabled` to `true` turns them on.

**Comment 2: approvals.** The `auto` permission policy in `default_config` means a call can pause until someone approves it. For an unattended run the answer to a paused call is `deny`. A blanket `allow` for all paused calls should never be used.

The revised request body for `POST https://api.anthropic.com/v1/agents`:

```json
{
  "name": "Coding Assistant",
  "model": "claude-opus-5-6",
  "tools": [
    {
      "type": "agent_toolset_20260401",
      "default_config": { "permission_policy": { "type": "auto" } },
      "configs": [
        { "name": "web_fetch", "enabled": false },
        { "name": "web_search", "enabled": false }
      ]
    }
  ]
}
```

This call returns the agent's `id`, such as `agent_abc123`.